**Q: I exported an Enterprise Admin API key for Claude Tag. Could my other Anthropic provider blocks start using it?**

Yes, if they share the configuration and name no credential of their own. The `anthropic_beta_claude_tag_*` resources, which call a beta API, manage Claude Tag in Slack for a Claude Enterprise organization and take an Enterprise Admin API key. Other blocks of the Anthropic Terraform provider can pick that key up from `ANTHROPIC_API_KEY`. Set `profile` in each of those blocks to prevent it, because a `profile` in the block is checked before that variable.

The Claude Tag resources also need a configuration or provider block of their own, pinned to the Claude Enterprise organization with `organization_id`.